A museum archivist has 3,000 scanned catalog entries and a script that sends them to Claude one at a time for short descriptions. The descriptions go into a database next month, so nobody is waiting on them, but the bill is larger than she would like.

The fit is a Message Batch, which sends many requests to the Claude API together instead of one by one. Each request in a batch costs 50% less than a standard request. The lower price comes with two trade-offs. Replies can take up to 24 hours to arrive, and they come back in any order, so the first entry she submits may not be the first description she receives. With a deadline weeks away, the wait costs her nothing, and her script only has to stop assuming that replies follow the order of submission.